To send audio later, a virtual microphone in the Zoom Video SDK for Windows has to keep hold of the `IZoomVideoSDKAudioSender*` pointer that the SDK hands it. Two assignments cover the pointer's lifetime:

```cpp
m_sender = sender;   // in onMicInitialize
m_sender = nullptr;  // in onMicUninitialized
```

The Zoom plugin's `VirtualMic` class stores the pointer when `onMicInitialize` runs and clears it when `onMicUninitialized` runs.